**Trying a server's tools through a chat with Claude**

Someone who wants to type questions, watch tools run and read Claude's answers in a terminal needs a program that handles the Model Context Protocol (MCP) server for them. The server does not have to be running beforehand, since the program launches it, establishes the connection and prints the available tools before the chat begins. That sequence of starting, connecting, listing and chatting is what the TypeScript client in the "Build an MCP client" tutorial performs each time it is run.